**Telling the demo how an Action ended**

After a one-click Action runs in the Claude Agent SDK email-agent demo, its TypeScript handler must say whether it worked and describe the result for a person, using `success` and `message`. It can also request an inbox refresh through `refreshInbox`, return structured values in `data`, and propose follow-ups as an array of `ActionInstance` objects in `suggestedActions`. Those three fields are optional. The returned object's type is `ActionResult`.

```typescript
return {
  success: true,
  message: "Archived newsletters older than 30 days",
  data: { archived: 12 },
  refreshInbox: true
};
```